`/brand-voice:discover-brand`, the brand discovery command in Tribe AI's Brand Voice plugin for Claude Cowork, has an instruction for the case where no platforms are connected. Claude is to tell the user which MCP servers the plugin supports: Notion, Atlassian Confluence, Box, Figma, Gong, Granola and Microsoft 365. It is also to say that Google Drive and Slack are available as native Claude integrations.